After reorganizing his repository, Callum notices that calls from Claude's scripts are being refused. He asks Claude for the exact wording and gets `the hook failed`.

Callum has Code Mode on, the experimental Claude Code feature in which Claude writes JavaScript that makes its tool calls. The error means that his `PreToolUse` hook failed on a call from code and so gave no decision, for example because the hook couldn't start. The fix is to find the failure in Claude Code's debug log and correct it.

The version affects when this error appears. Callum sees it on versions before v2.1.329. On later versions, it can appear after feature-flag fetching is turned off during a session. If he updates, he should still repair the hook: on v2.1.329 or later, a `command` or `http` hook with no `onFailure` set lets a call go on to permission checks after such a failure, with rare exceptions.